An orchard irrigation product has all its MCP servers on one small subnet. Its developer considers writing a wrapper script that checks destination addresses so that a typo in the forwarding table cannot send traffic elsewhere.

The MCP tunnel proxy, part of MCP tunnels on Claude Platform (research preview), already validates upstream IPs. `upstream.disable_ip_validation` defaults to `false`, and `upstream.allowed_ips` lists what the proxy is allowed to connect to. That list takes IPv4 CIDR ranges or single addresses, and its default is the RFC1918 private ranges. To narrow it, the developer sets `upstream.allowed_ips` to the subnet, such as `10.8.1.0/24`, or to individual addresses such as `10.8.1.5`.

The other field does the opposite: setting `upstream.disable_ip_validation` to `true` turns validation off entirely. The two are mutually exclusive, so a configuration uses one or the other.